**The `build-connector` skill**

`build-connector` is a skill included in the Claude for Small Business plugin. It gets Claude talking to a tool for which nobody built an official connector. The skill works out what the system is, then checks the Claude connector directory for an existing connector first. When there isn't one, it links the tool through Zapier.